`claude-code/`, `claude-code-fixed/`, and `claude-code-vm/` are folders in the application-data directory of Claude Desktop on third-party (3P). They hold the Claude Code binary, a copy of it on macOS that Code sessions can start from, and a Linux build of it for Claude's virtual machine (VM). A fourth folder, `vm_bundles/`, has a cached copy of the VM workspace bundle and the data disk that the app creates to hold tasks' home directories inside the VM.